Composing a YAML or JSON request body to pass to the `ant` CLI on stdin requires knowing which fields the endpoint accepts, and handling the result requires knowing the shape of the response. Request fields, response schemas and endpoint-specific parameters are all described in the Claude API reference. Because that reference covers every API resource exposed by `ant`, the command-line tool for the Claude API, it is the place to look whichever resource the command addresses.